How does a newly accepted Model Context Protocol extension reach its `ext-` repository and get mentioned in the main spec? Its author is expected (SHOULD) to open a PR that does both. More clients, servers and SDKs are then permitted, though not obliged, to implement it (MAY). This is what follows approval of an extension SEP according to SEP-2133, the MCP proposal created 2025-01-21 and preserved in Final status as a record of the accepted design.